**Respond automatically and edit rights in Claude Tag**

Respond automatically is a Claude Tag setting on a channel's settings page, and it controls whether Claude replies without being tagged. The channel instructions, the person-written rules Claude reads in every new thread, are on the same page. By default, both can be edited by anyone in the channel who is a member of the Claude organization. An admin can change that by making the page read-only for members.